**A linked customer hit a bug on our side, and we'd like to absorb the cost of rerunning their jobs. How do we put those calls on our own bill?**

Linked billing (beta, part of Claude Platform OAuth) lets you pick the payer on each Claude API request, and two forms charge you:

- Send no `billing_policy`. The `user-profiles-billing-2026-10-01` beta header is optional then.
- Send `billing_policy` as `{"type": "billing_policy", "bill_to": "self"}`. This form requires the beta header.

In both forms, keep the customer's user profile ID in the `anthropic-user-profile-id` header, so the request counts in that profile's usage. One exception applies: when Anthropic has limited your organization to billing customers, the API refuses either form with `linked_billing_required`.